**Q: I saved a plugin I built in Claude and told my team to try it, but nobody has it. Doesn't saving it share it with everyone?**

Saving doesn't share it. A plugin, the group of files that teaches Claude a specific job, is added to your own account when you select Save plugin, and sharing with teammates isn't automatic. You have four ways to get it to them:

- Share the plugin as a `.plugin` file.
- Host it on GitHub, so teammates can get your updates.
- Have an admin provision it across your organization.
- On Team and Enterprise plans, select Share to give it to specific people.

The first three are general options, while Share is tied to the Team and Enterprise plans.